An honest verdict on a Claude cost migration reports cost, average quality and run-to-run noise as separate findings. The measured migration on a frontier-hard eval ended with one finding of each kind. First, the cost cut was firm. Second, mean quality was comparable to the baseline within noise. Third, results were noisier than the baseline: the winning configuration scored 11, 6 and 11 of 20 across three fresh confirm runs and failed its pre-registered stability clause.